Wain Kellum, CEO of the digital asset management company Canto, believes that a leader today has to become a builder and that transformation only happens if the CEO leads from the front. He is not an engineer. He told Anthropic that he began with a simple app and then wanted a version on the Apple App Store with Apple Health integration. That project had him using Claude Design, Claude Code, and a browser sidebar for the web server, the database server, and the Apple developer tasks.